No vulnerabilities and safe operations: that is how the plugin-dev plugin's command-development skill defines a secure slash command for Claude Code marketplace distribution. A command that works in real environments and has its edge cases handled counts as tested, and one with full documentation and every feature working counts as complete. The three belong to the Quality Standards list in `marketplace-considerations.md`.